**The Carbone Skill: Scope and Coverage**

Carbone is a declarative templating language, and the Carbone Skill, listed in the Claude plugin marketplace, is its official templating reference. The listing says that the skill gives Claude complete knowledge of the language, and it summarizes that knowledge under six headings: tags, loops, conditions, formatters, aggregators and output formats.

The coverage begins with syntax. Two kinds of tag are named, each with its own written form:

```
{d.path}   data tag
{c.path}   complement tag
```

Alongside these tags, the skill covers aliases, i18n translations and in-template options.

A second group of topics goes past the basic tags to loops, conditions, formatters and aggregators. The Carbone Skill also extends to what its listing calls advanced features, with dynamic images, barcodes and digital signatures given as the examples.

According to the listing, installing the skill lets Claude put this knowledge to work in two ways. One is designing a Carbone template from scratch. The other is embedding correct Carbone tags into a generated document. Both are described as working across all supported output formats, of which there are eight: DOCX, XLSX, PPTX, ODT, ODS, HTML, Markdown and PDF.